The `fallbacks` examples, also known as the refusal-fallback examples, are runnable programs about falling back after a refusal when calling the Claude API. They cover three topics: registering middleware on the client side, fallback state, and the server-side `fallbacks` parameter. Anthropic ships them under `examples/` in the Python, TypeScript, Java, Go, Ruby, C# and PHP SDK repositories on GitHub. The Rust SDK repository is the exception and does not have them.